`maxAgeMs` is a value that a client of the MCP Events extension (Beta, `io.modelcontextprotocol/events`) can pass together with a stale cursor, a cursor being the stored position in the event stream from which the client resumes. It puts a bound on how far back replay reaches. A host that has been offline for a week can use `maxAgeMs` to receive at most, for example, the last five minutes of events in place of the whole backlog since its old position.